Something odd is happening in a museum's collections tool. Its agent can still open and correct notes about existing artifacts, but every attempt to start a note for a newly acquired piece fails, and so does the developer's import script.

That pattern matches a full memory store in Claude Managed Agents (beta), the feature that keeps an agent's notes between sessions. At 10,000 memories, a store rejects new ones by both routes. Direct calls to `POST /v1/memory_stores/{memory_store_id}/memories` fail, whether made as `client.beta.memory_stores.memories.create()` in Python and Ruby, `client.beta.memoryStores.memories.create()` in TypeScript or `client.Beta.MemoryStores.Memories.New()` in Go. The agent's own file writes to unmapped paths fail too. Memories already stored stay readable and editable, which explains why corrections go through. To recover, delete stale memories, or attach a fresh store for new content and keep the full one attached as `read_only`.